A claim that a security fix preserves existing behaviour can rest on review alone, without any test having been run. This happens when reviewers mark the patched code as exercised by none of the project's tests, and the patch then says that no project test of it was run. Patches suggested by the Claude Security plugin for Claude Code carry this note so the reader knows what the behaviour claim is based on.